**`auth.claude.com` and the Claude API as error sources in linked billing**

`auth.claude.com` returns the errors that occur while a customer is being linked to an app in Claude Platform OAuth linked billing (beta). The Claude API returns the other group, the errors raised while billing. A linking error reaches the app in one of two places: on its redirect URI or from the code exchange. Either way, no connection is made. A connection is the record tying the customer's Claude organization to one of the app's user profiles.